**Decision guide: choosing a Claude for Financial Advisors skill**

Anthropic's Claude for Financial Advisors plugin offers eight skills, which are prepared workflows for Claude Cowork. Start from the task in hand.

**Is material about to go to a client?** Use `/compliance`. It pre-checks client-facing material against the SEC Marketing Rule, antifraud, books-and-records and Reg BI (Regulation Best Interest). The output is a findings table, suggested disclosures and a clean redraft. If you ask it for a draft, it writes one to the checklist's standard and puts that draft through the same review.

**Has a portfolio possibly drifted?** Use `/portfolio-rebalance-review`. It covers performance, model mapping, and drift versus the IPS (investment policy statement) or model. You receive a draft tax-aware rebalance plan to evaluate and a memo documenting your rationale, and you can request alternatives.

**Does the household hold alternative investments?** Use `/alts-brief` for a meeting-ready read that sizes them against the liquid book.

**Could account paperwork disagree with the estate plan?** Use `/estate-and-tax-brief`. It cross-checks the plan against how accounts are actually titled and who the beneficiaries are, looks back at the prior tax year, and can optionally add follow-up tasks to the CRM (customer relationship management system).

**Is the task about setup, a prospect or a meeting?** The other four skills apply: `/onboarding` for first-run setup, `/prospect-intake` for a prospect's statements, `/pre-meeting` before a client review and `/post-meeting` afterward.